**`gcloud auth application-default print-access-token` for raw HTTP calls**

On a machine with the gcloud CLI, this command prints an access token from Application Default Credentials (ADC):

```bash
gcloud auth application-default print-access-token
```

That token is what a raw HTTP request to Claude Models on Google Cloud (Anthropic managed) sends in its `Authorization: Bearer` header. Because access tokens are short-lived, run the command again whenever a token is needed, and don't keep a stored copy for later calls.